An animation studio's leaver checklist has one line: "remove Claude access." Some leavers are freelancers finishing a single film's workspace but staying for other work, and others are leaving the studio entirely.

The Admin API has a separate Python call for each case, so the checklist needs two lines.

```python
client = anthropic.Anthropic()

# Off one project only
removed_member = client.organization.workspaces.members.remove(
    "user_01WxYzAbCdEfGhJkMnPqRsTu", workspace_id="wrkspc_01JwQvzr7rXLA5AGx3HKfFUJ"
)
print(removed_member.user_id)

# Out of the organization
removed_user = client.organization.users.remove("user_01WxYzAbCdEfGhJkMnPqRsTu")
print(removed_user.id)
```

The workspace call takes the person out of one workspace, and its result identifies them as `user_id`. The organization call removes the person from the organization, and its result uses `id`. Logging code has to read the matching field. In a Claude Console organization, both calls send an access token from `ANTHROPIC_AUTH_TOKEN`, with `ANTHROPIC_API_KEY` unset.